**Is the exported dashboard data anonymous?**

*Question:* I heard the Compliance API skips each person's private content when it exports a dashboard, so I take it `files/_data.jsonl` is anonymous. Is that right?

*Answer:* That conclusion doesn't follow. The file does omit each person's private content, but its records can still identify people. This applies to `files/_data.jsonl`, the content file in the ZIP archive that `GET /v1/compliance/apps/code/artifacts/{artifact_id}/content` returns, for both Claude Data dashboards (`claude_dashboards`) and Claude Motion films (`claude_motion`).

Dashboards carry one more caution. Their exported content includes saved query results, and those results contain rows that were fetched with one member's access to a data source. Anyone who opens the file can read rows that the member's access retrieved.